Plus AI MCP is a plugin listed on the Claude marketplace. It connects Claude to Plus AI so that a user can create and edit professional PowerPoint presentations directly from Claude. Plus AI, in the words of its own listing, is an AI agent and set of tools for professional presentation makers, and the plugin brings those presentation capabilities into a Claude conversation.